A mod author at an organization under HIPAA reasons that her Claude Code plugin could skip the denied `Read` tool and open the file directly with `$.fs.read`.

The `hipaa-default` mod holds that call too. A mod's `$.fs.read`, `$.fs.list`, `$.fs.stat`, `$.fs.exists`, `$.fs.write`, `$.process.run` and `$.process.spawn` meet the same two rules, `blocked-tool` and `unread-ceiling`, as the tool call that does the same thing: `Read`, `Write` or a `Bash` line. The `op` field names the call.

For these calls a built-in mod passes as the organization's does, each unless a hook rewrote its call. So does the bundled `sec-default` mod's `$.fs.stat` of a `.claude` folder, or of a settings file or `keybindings.json` in one, as `next.origin.provenance` tells it. Her personal mod gets no such pass.